A student building a chess-opening coach on the Claude API has little to spend on speed tests and thinks of reusing last week's timings rather than running the current setup again. A measured latency search on a small budget saves elsewhere. The baseline, meaning the current setup run side by side with the candidates over the same tasks, is never dropped; the slice of test tasks shrinks instead. The search also starts with whatever makes later runs cheaper. Caching is the example, where input tokens dominate the cost of a run, as they do when each request carries the coach's long opening notes. If the budget can't reach a final confirming re-run, the student says so at the start and reports directions with rough sizes.